A newly promoted sales manager is making his first hire. He needs the basic conditions of the job written down, and he also wants private pointers in case the candidate asks for more money.

The output template of the `/draft-offer` skill in Anthropic's HR plugin, found in the `knowledge-work-plugins` repository, keeps these in two separate sections. Terms lists the start date, the manager the hire reports to, the location (office, remote or hybrid) and the employment type, shown in the template as `[Full-time, Exempt]`. Notes for Hiring Manager is written for him:

```markdown
### Notes for Hiring Manager
- [Negotiation guidance if needed]
- [Comp band context]
- [Any flags or considerations]
```

A comp band is the pay range for a role and level. He gets both sections by running `/draft-offer` with the role and level.